An innovation lead has a spreadsheet of AI proposals, nearly all about saving time, and no rule for choosing among them. Eric Pace, Head of AI at Cox Communications, described his company's approach in Anthropic's June 25, 2026 Q&A. Most companies he talks to go after efficiency AI, he said, which everyone needs, but president Mark Greatrex pushed Cox to attend to top-line growth and experience too. Greatrex set revenue growth, experience and expense as the focus and gave the team carte blanche, meaning full freedom, to find the best ways to get the benefits. Pace said the governance Cox had in place let the team "say no to a lot of ideas" and focus only on those it believed would drive real benefit.